Priya runs a small bakery and has used Claude on the free side for months to draft menus and reply to catering inquiries. She has never paid for it. A friend forwards her a discount code, and she wonders whether it is meant for someone like her or only for people who already pay.

She is the kind of user these offers are aimed at. Coupons and promotions for Claude are generally only available to people trying out a paid plan for the first time, and Priya has no paid subscription now or in her history. One exception matters when she decides how to pay: subscribers who go through an App Store, on iOS or Android, are unable to take advantage of promotions at this time. A direct Claude subscription is the route that avoids that restriction.